**Q: Two things about Claude Tag: can a channel follow the newest Opus automatically, and does Claude remind people who haven't signed in only once?**

The Claude Code 2.1.284 changelog covers both in its Claude Tag entries. On models, it added family choices such as "Opus (latest)" for a thread, a channel default or your DM, so the choice follows the newest model in that family. On sign-in, the single reminder was the earlier behavior. The release changed Claude Tag so that Claude posts its private sign-in notice at every @mention from someone who hasn't connected their Claude account, instead of going quiet after the first.